One catch-all handler in a subtitle-translation service treats every key-related failure from Claude's Messages API alike: wait and try again, forever. Sometimes that works, and sometimes it loops for hours.

The handler is merging two different failures of a customer-managed encryption key (CMEK), the key kept in your key management service (KMS):

| Situation | Status | Code |
| --- | --- | --- |
| The key is disabled | 400 | `cmek_key_disabled` |
| Anthropic can't reach the key, as in a KMS outage | 503 | `cmek_key_unreachable` |

Branch on the code. A `cmek_key_unreachable` request can be retried, and it keeps failing only until Anthropic reaches the key again. A `cmek_key_disabled` request fails for as long as the key stays disabled, so the service should stop looping and alert whoever manages the key. After re-enabling, it must resend those requests itself, because they aren't retried for it.